**MCP servers in a Claude Code plugin**

MCP servers are a plugin component that Claude Code reads from JSON definitions. Anthropic's plugin-structure skill allows two locations for those definitions: a file named `.mcp.json` at the plugin root, or inline in the manifest, `plugin.json`. The servers start automatically when the plugin is enabled, and the skill states that they integrate with Claude Code's tool system.